A platform that routes Claude traffic on Amazon Bedrock through application inference profiles has to drop them for its Enterprise Frontier Safeguards (EFS) customers. EFS requests must name the end customer's project, and naming that project rules out an application inference profile on the same request. When the call is made with an AWS SDK rather than the Anthropic SDK, the project's ID is supplied as `projectIdentifier`.